Beatriz supports a franchise group on Claude Enterprise, and her tool that reads Plugin settings across member organizations fails in two ways: some calls return 400 and others return 404. She needs to know which fix belongs to which error.

Her tool calls the Plugins API endpoint `GET /v1/organizations/plugins/{plugin_id}/installation_settings` with `organization_id`, the query parameter that names the organization to read. A 400 comes from a value that is neither a UUID nor an `org_`-prefixed ID, such as a company name. For this parameter, a 404 has three causes:

- The organization is not a child of the key's parent.
- The Plugins API is not available in that organization.
- The key may pass only its own organization's ID and passed another.

Beatriz corrects the ID format for the 400s and checks the organization and the key for the 404s.